The Claude Community Ambassadors program, Anthropic's program for local Claude community leaders, admits members in steps. A candidate first completes an application covering their background, their experience and why they want to build their local Claude Community. Anthropic reviews every application and invites qualified candidates to interview in a short screening call. Those who are accepted sign the Ambassador Agreement, join the private Slack and start planning their first event.